**When the condensed session view doesn't explain an agent's choices**

Say a code-reviewing subagent in Claude Managed Agents (beta) returns an odd report, and you want to know which tools it called and how it reasoned. The primary thread won't show all of that, as it receives proxied critical events rather than a subagent's full activity. The detail lives with the session thread associated with that agent. You can list the thread's past events, or follow them by connecting to `/v1/sessions/{session_id}/threads/{thread_id}/stream` with the session's ID and the thread's ID.